Several proposed rules are open for public comment at once, and a lawyer at a trade association keeps losing track of which ones the group decided to respond to and when each window closes.

The NPRM Comment Tracker, part of the `regulatory-legal` plugin in Anthropic's Claude for Legal repository, is built for this. NPRM stands for notice of proposed rulemaking. The agent does three things: it reviews open NPRM comment periods, logs decisions, and tracks deadlines. It runs on demand with this command:

```
/regulatory-legal:comments
```

The lawyer can use it to see the open periods, record whether the association will comment, and keep the dates in view. The plugin works in Claude Cowork or Claude Code. Its output is a draft, and a lawyer reviews, verifies and takes professional responsibility for anything that goes out.